**Exact dict shape for telling Claude a tool call failed, in Python?**

```python
{
    "type": "tool_result",
    "tool_use_id": block.id,
    "content": str(exc),
    "is_error": True,
}
```

This is for a manual tool loop on the Claude API. `block` is the `tool_use` block in which Claude requested the call, so `block.id` ties the result to that request. `exc` is the caught exception, and `str(exc)` puts its message in `content`. Structurally, the `is_error` flag is all that separates this from a successful result: the type is still `tool_result`, and the ID matching works the same way. Claude receives the flag along with the error text. Remember that Python spells the value `True`.